**Draining** in the Claude Console, or `draining` in the Admin API, is what a customer-owned bucket shows after its last workspace detaches in Enterprise Frontier Safeguards (EFS, in beta). The status can appear early and has no end date, so it isn't a reliable sign that writes have stopped. For a Google Cloud bucket, send test requests with no sensitive data from each workspace, and repeat this listing, using your own bucket name and organization ID, until no new objects arrive:

```bash
gcloud storage ls --recursive --long gs://acme-claude-retention/8a3f2c1e-5b7d-4e9a-a1c6-2f4e8d0b7c35/safeguards-data/slab/
```